**Our team has a mix of Claude Enterprise MCP tunnel installs, all on 3.0.0 or later. Where does each kind keep the CA certificate I'm supposed to fingerprint?**

The location of the certificate authority (CA) certificate depends on how the install was set up:

- **Helm:** the `ca.crt` key of the Kubernetes secret `mcp-tunnel` in the `mcp-tunnel` namespace. An install with another name uses that name instead.
- **Docker Compose:** the file `data/ca.crt` in the deployment directory, on the first host if you added hosts.
- **Your own server certificate:** the `ca.crt` of the CA that signed the `tls.crt` deployed on that install, which might not be your newest CA.

The third case overrides the other two. When an install serves a certificate you supplied, use your signing CA's `ca.crt` whether it runs on Helm or Docker Compose.